An operations engineer at a furniture retailer is writing the setup checklist for colleagues' laptops. The team plans to describe its Claude-based product-question agent in infrastructure code, and she wants the prerequisites settled before anyone writes a line of HCL.

The tool for this is the Anthropic Terraform provider, which is in beta and manages Claude Platform resources as code. Her checklist has three items:

- Terraform 1.11 or later. A laptop with an older release needs an upgrade.
- The `ant` CLI, the command-line tool whose `ant auth login` command signs a developer in at a terminal.
- An organization with access to Claude Managed Agents. This item applies when the configuration manages Managed Agents resources, such as agents and environments.

Because the retailer wants to define an agent, all three apply. The third is a property of the Anthropic organization, so installing software on a laptop cannot satisfy it.